**Q: I figured Claude would have to empty a memory folder file by file before removing it, so my handler refuses non-empty directories. Correct?**

That is stricter than the recommended behavior. The `delete` command of the Claude API memory tool (`memory_20250818`) takes one `path`, which can be a file or a directory. Given a directory, your handler removes it along with everything inside it, recursively.

```json
{
  "command": "delete",
  "path": "/memories/old_file.txt"
}
```

Your application performs the removal, since the tool is client-side, and then returns the recommended string `"Successfully deleted {path}"`, here `Successfully deleted /memories/old_file.txt`. One directory is exempt: reject a `delete` aimed at the memory root, `/memories`, which the tool description tells Claude it cannot delete.